Ingrid is a backend engineer who has picked up a ticket: the internal admin console must let staff open, edit, close out and browse the hold cases kept in Zoom chat. Before writing any code, she wants the permission list for the app.

Zoom Team Chat groups these endpoints under Legal Hold and calls each case a matter. The granular OAuth scopes reference in the Zoom plugin for Claude, from Anthropic's knowledge-work-plugins repository, lists every Legal Hold endpoint only with an `:admin` scope, so Ingrid has no unsuffixed or `:master` form to choose. The four matter scopes, which are OAuth permission strings, are:

| Endpoint | Scope |
|---|---|
| Add a legal hold matter | `team_chat:write:legal_hold_matter:admin` |
| Update legal hold matter | `team_chat:update:legal_hold_matter:admin` |
| Delete legal hold matters | `team_chat:delete:legal_hold_matter:admin` |
| List legal hold matters | `team_chat:read:list_legal_hold_matters:admin` |